**Need prompt wording that makes Claude Fable 5 check itself periodically on a long task. Anything recommended?**

Yes. For long-running tasks on Claude Fable 5, the recommended self-verification instruction is:

```text
Establish a method for checking your own work at an interval of [X] as you build. Run this every [X interval], verifying your work with subagents against the specification.
```

Replace `[X]` and `[X interval]` with the cadence you want. The wording has Claude Fable 5 create a checking method, repeat it throughout the build, and measure the work against the specification. Keep the part about subagents, because separate verifiers that start with fresh context tend to do better than the model critiquing its own output.